**Lecture notes: the layers of a Claude Compliance API integration**

An integration for a Claude Enterprise organization can be pictured as layers, each giving meaning to the one before it.

**Layer 1: events.** The Activity Feed supplies per-event records. Building around it raises three design decisions: the feed-consumption pattern, the plan for correlating events in a SIEM (a security information and event management system), and the retention approach. Changes on the Security posture page can also be brought into the SIEM and other security tools through the Compliance API.

**Layer 2: organizational context.** An event names an organization and an actor. To place them, the API lets you enumerate linked organizations, members, roles, and directory groups. It also lets you read the effective settings of each organization, meaning the settings in force there. For a key that covers the parent organization, the directory endpoints return data from every linked organization.

**Layer 3: content.** An event such as `claude_chat_created` carries a `claude_chat_id`. Content endpoints go further and read chat content, files, and project attachments. They also delete on demand, for three object types: chats, files, and projects. A Compliance Access Key is required for both the reads and the deletions, and these endpoints serve Claude Enterprise data only.

**Why layers 2 and 3 matter when comparing features.** Inference hooks pass each governed prompt to an organization's AI security server before inference. The Compliance API retrieves records later and returns richer data than hooks do. Organization settings from layer 2 and full non-text files from layer 3 are examples of that difference.

**Review question.** Which key type reads a project attachment? A Compliance Access Key carrying the relevant scope.